**Q: My old project notes say to use Claude 3 Sonnet for high-volume work like sales forecasting. Where does that come from, and is it a general rule?**

Your notes match a description from 2024. The evaluation set of the Claude Cookbook guide on retrieval augmented generation, published July 2, 2024, described Claude 3 Sonnet as the model with the optimal balance between intelligence and speed for high-throughput tasks. It gave sales forecasting and targeted marketing as examples of such tasks.

It isn't a general rule. That evaluation set was written for older models, and the claim concerns Claude 3 Sonnet specifically. It says nothing about how current models compare for the same work.